**Where the Claude Platform IP allowlist doesn't apply**

The IP allowlist of a Claude Platform organization, a beta control that admits covered requests only from listed IP ranges, leaves out four ways of accessing Claude:

- Claude in Amazon Bedrock
- Claude Platform on AWS
- Claude Models on Google Cloud
- Claude in Microsoft Foundry

Adding ranges to the list has no effect on any of these.